**With a gateway in place, all Claude Code traffic goes through it, so I can block direct access to Anthropic at the firewall. Correct?**

That's a mistake, because the gateway doesn't carry everything. A gateway, the proxy your organization runs between Claude Code and a model provider, routes model API requests. Claude Code also performs version checks and downloads, and it sends those directly to Anthropic, outside the gateway path. Your network therefore still has to permit egress to the domains that Claude Code requires. Traffic outside the gateway path can be reduced, but that is configured separately from the gateway, and deploying a gateway doesn't do it for you.